The 400 message fragment `only when the call's tool is a custom tool that the request defines` states which calls can be async in the Claude Messages API: those to a custom tool defined in the request. It appears when a call to another kind of tool, the bash tool or the wait tool for instance, gets a result with `status: "running"`. To fix it, edit `messages` so that one final result stands in place of all of that call's results. Send it after the tool has finished, as with any tool call.